**Q: Fee calculations have to be exact. How does Anthropic suggest investment firms handle those with Claude?**

They run as code. Anthropic's guide "The AI investment firm" says exact calculations, naming limit checks, fee calculations and reconciliations, run as deterministic code, meaning code that gives the same result each time for the same inputs. That code can be tested and audited.

Claude's part in the guide's setup has three pieces: it writes the code, it writes the tests, and it explains what the code flags. For a fee calculation, the number comes from the tested code, and Claude's explanation covers whatever that code raises.